A blocked file's name, size, modified time and link can still appear when Claude lists a SharePoint or OneDrive folder. A search may also surface a blocked file's name, or the subject, sender, recipients and date of a blocked email, until Microsoft's search index has picked up the label. Mail folder lists are tighter, dropping both blocked messages and those with an undeterminable label. All of this is expected behavior of Microsoft Purview sensitivity label blocking in the Microsoft 365 connector on Claude Enterprise plans.